**Q: Ran the MCP TypeScript SDK v1-to-v2 codemod. How do I find whatever it skipped?**

Search the project for the marker `@mcp-codemod-error`, which flags the spots the codemod could not rewrite safely. The Node/TypeScript SDK v2 guide in the mcp-builder skill (anthropics/skills repository) gives the full sequence, run at the package root:

```bash
npx @modelcontextprotocol/codemod@latest v1-to-v2 .
grep -rn '@mcp-codemod-error' .   # Spots the codemod could not rewrite safely
npx tsc --noEmit
```

The `grep` line lists each marked location so that you can fix it by hand. After that search, the guide runs the TypeScript compiler with `npx tsc --noEmit` as the third step of the sequence.